**Assigning a cost code and team to a claude.ai project**

To have a Claude Enterprise project's usage reported under your own codes, send each category's name (the tag key's `key` field, not its `id`) with the value you want. In Python, the beta Admin API call is `client.beta.organization.apps.projects.tags.update("claude_proj_01KGp4eZNug9ri4kE35RSppq", tags={"cost_code": "CC-4410", "team": "research"})`. You get back the project's full set of tags as it stands after the update:

```json
{
  "type": "project_tags",
  "claude_project_id": "claude_proj_01KGp4eZNug9ri4kE35RSppq",
  "tags": {
    "cost_code": "CC-4410",
    "team": "research"
  }
}
```